The Orion plugin for Claude lists ten tools for Redtail, which is Orion's CRM. Each name starts with the prefix `redtail_`, distinguishing it from the plugin's tools for Orion Connect, the portfolio accounting solution that the plugin also connects to Claude. The ten Redtail tools are:

```
redtail_add_activity
redtail_add_opportunity
redtail_create_note
redtail_get_activity
redtail_get_contact
redtail_list_activity_reference_data
redtail_list_opportunity_reference_data
redtail_search_activities
redtail_search_contacts
redtail_search_opportunities
```